One product's sessions can require calls to both Compliance API session paths. An employee at a Claude Enterprise organization might work in Claude Desktop on their machine, start another session from claude.ai on web or mobile, and have a scheduled task run in the cloud. If the product is Cowork, the desktop session is at `/v1/compliance/apps/sessions/local` with `product_surface` (the product identifier) set to `cowork`. The cloud ones are at `/v1/compliance/apps/sessions/remote` with `cowork_remote`. Neither is in beta.